Samir, a graduate student, reads long explanations from his bot on Telegram and notices that they break into several messages, sometimes in the middle of a sentence. He wants to know why they split and how to get cleaner breaks.

Replies are split because Telegram rejects messages over 4096 characters. The Telegram plugin for Claude Code has two keys for this in `~/.claude/channels/telegram/access.json`. The key `textChunkLimit` sets the threshold at which a reply is split, and the plugin's example config uses 4096. The key `chunkMode` picks the split strategy: `length` cuts at the limit, while `newline` prefers paragraph boundaries.

```jsonc
"textChunkLimit": 4096,
"chunkMode": "newline"
```

Samir wants `newline`, since it favors breaks between paragraphs over a cut at an exact character count. He can run `/telegram:access set chunkMode newline` in his Claude Code session.